**If I call Claude Fable 5.2 without setting effort, which of Anthropic's SWE-bench Pro results applies to me?**

The `high` one. On the Messages API, Claude Fable 5.2 defaults to `high` effort, the setting that trades cost for intelligence. Anthropic's figures for this model on its SWE-bench Pro coding subset come from one run at `high` and one at `low`.

The `high` score includes a conservative scoring call. A safety monitor in the evaluation environment stopped one attempt before it finished, and that attempt counts as a failure even though the changes it had already made passed the tests. Leaving that attempt out would put Claude Fable 5.2 at 96.5% for `high`.